A coffee exporter has just registered its brand in a country whose renewal rules its paralegal has never handled, and a local law firm there manages the filing. The portfolio skill in Anthropic's claude-for-legal ip-legal plugin lists built-in mechanics for US, Madrid and EUIPO trademarks, US, EPO and national patents, US copyright and domains. For a jurisdiction outside that list, the maintenance mechanic is captured in the register's `custom_rules` block:

```yaml
custom_rules:   # non-built-in jurisdictions captured manually
  []
```

Running `/ip-legal:portfolio --add` captures such a rule when the jurisdiction isn't built in. The report then surfaces the asset as `agent_managed`. The paralegal confirms status with the foreign associate, because the skill is meant to avoid computing a date under rules it doesn't understand.